**How to run a triage with `is-this-a-problem`: context, call and destination**

These steps describe what the `is-this-a-problem` skill, from the product-legal plugin in Anthropic's anthropics/claude-for-legal repository, instructs Claude to do around a quick legal question.

1. **Settle the matter context.** Claude checks `## Matter workspaces` in the practice-level CLAUDE.md. For in-house users `Enabled` is `✗` by default, so practice-level context applies and the matter machinery stays invisible. When workspaces are enabled and no matter is active, Claude asks the user to run `/product-legal:matter-workspace switch <slug>` or say `practice-level`. Outputs go to `~/.claude/plugins/config/claude-for-legal/product-legal/matters/<matter-slug>/`, and another matter's files are never read unless `Cross-matter context` is `on`.

2. **Match the question to the risk calibration table.** A "usually FYI" pattern earns a one-line all-clear. A "usually requires work" pattern means naming the task (a privacy impact assessment or PIA, a vendor review, a claims check), quoting the table's timeline and offering to begin. With "usually blocks", the reply is: "Hold on — [pattern]. This needs a real look before anyone commits to a date. Let's talk." A question with no match is reported as such and referred for a human look.

3. **Check the destination before producing output.** If the user has named where the reply is going, Claude asks whether that place is inside the privilege circle. Protection is waived by public channels, company-wide lists, a counterparty or opposing counsel, vendors, and clients in the case of work product.

4. **Offer versions when the destination looks outside the circle.** Claude flags the issue and proposes a privileged version for legal only, a sanitized version for the wider channel, or both. It is told not to apply a privileged header silently and then help paste the text where the header gives no protection.